Two trust policies sit side by side on a developer's screen. Both come from buckets behind a Claude-based invoice-matching service, yet one expects a two-part value after `anthropic-efs:` and the other a one-part value. The developer suspects a typo.

Both forms are intended. In the Amazon S3 setup for a customer-held bucket with Enterprise Frontier Safeguards (EFS), Anthropic has to present an external ID (`sts:ExternalId`) to assume the transcripts role or the review role. The CloudFormation template chooses the value by whether a user profile ID is set:

```yaml
sts:ExternalId: {"Fn::If": [HasUserProfileId, {"Fn::Sub": "anthropic-efs:${OrganizationId}:${UserProfileId}"}, {"Fn::Sub": "anthropic-efs:${OrganizationId}"}]}
```

With a user profile ID, the required value is `anthropic-efs:${OrganizationId}:${UserProfileId}`. Without one, it is `anthropic-efs:${OrganizationId}`. The line above comes from the review-only copy; customers deploy the file from the Claude Console's **Connect storage** dialog box.